**Q: What kinds of tool entries should my Terraform code expect when it reads a Managed Agents agent on Amazon Bedrock?**

Plan for four. The `anthropic_beta_bedrock_agent` data source in the Anthropic Terraform provider has a `tools` list, which holds the tool configurations available to the agent with every default filled in. Its read-only nested attributes are:

```
tools.agent_toolset_20260401
tools.custom
tools.mcp_toolset
tools.memory_toolset_20261030
```

Two of the names end in numeric suffixes that differ from each other: `20260401` for the agent toolset and `20261030` for the memory toolset. The `custom` and `mcp_toolset` attributes have no suffix. Because the provider is beta pre-release software, breaking changes may require updates to configuration that refers to these names.